**Worked example: a healthcare data processor moves from the Claude API to Claude Enterprise**

A healthcare data processor signed a Business Associate Agreement (BAA) for Claude API usage in October 2025. It now plans to process protected health information (PHI) through a Claude Enterprise plan, and its staff want to use Claude Code and Cowork.

**Is the HIPAA-ready offering meant for this company?** Yes. It is designed for HIPAA-covered entities and their business associates, a group that includes healthcare data processors along with providers (hospitals, clinics, physicians), health plans and insurers, business associates handling PHI for covered entities, and other HIPAA-regulated entities. Since PHI will pass through Claude, the company needs the offering, which combines a BAA with functionality and safeguards designed to support HIPAA compliance requirements.

**Does the October agreement carry over?** No. A Claude API BAA signed before December 2, 2025 covers API usage only, so the company must sign a new BAA with its Anthropic account team to add the HIPAA-ready Enterprise plan. An agreement signed after that date can cover both under a single BAA.

**Can staff use PHI in Claude Code once HIPAA is enabled?** Suppose the account doesn't have zero data retention (ZDR), which is limited to qualified accounts. Until the Primary Owner applies the separate HIPAA configuration, Claude Code is then available but not covered. With ZDR enabled it would be covered. Cowork is available but not covered at this stage. PHI stays out of every uncovered product.

**What would that configuration apply to?** It applies to Claude Code (local mode), meaning the terminal and the Code tab of Claude Desktop, and to Cowork (local mode), meaning Cowork in Claude Desktop. It is currently available only to organizations with an Anthropic account team.